The incident-response skill is one of the skills in the Engineering plugin, published in Anthropic's GitHub repository anthropics/knowledge-work-plugins at `engineering/skills/incident-response/SKILL.md`. Its stated job is to "Manage an incident from detection through postmortem." The workflow it gives Claude covers triaging the incident, communicating about it, tracking mitigation, and writing a blameless postmortem once the incident is resolved.